An actuary hears colleagues on the underwriting floor mention a way to get Verisk insights inside Claude. He assumes it was made only for people who underwrite, and he asks whether someone in his role is meant to use it.

He is among the intended users. The Claude marketplace listing for the Verisk Underwriting Intelligence plugin says it is designed for underwriters, actuaries, product teams and other insurance professionals. Actuaries are named directly, and a product manager in the same company would fall under product teams. The closing phrase, "other insurance professionals," extends the audience beyond those three groups to others working in insurance. Job title alone does not settle access, though: the plugin brings select Verisk underwriting content into Claude for authorized customers.